A landscape designer named Tobias has two different wishes on two different days. On Monday he only wants to know which prospects matter most. On Thursday he wants those prospects lined up with time already blocked on his calendar.

Anthropic's small-business plugin handles these two requests differently. The lead-triage skill is meant for when an owner asks to prioritize, score or rank leads, asks "who should I call first," or asks about their pipeline. Monday's request belongs there: Claude ranks his HubSpot leads, drafts follow-ups and proposes calendar times for him to book.

Thursday's request routes instead to `/call-list`. That command is for an owner who wants the ranked leads turned into a call list with time blocked on the calendar. It runs lead-triage first, so the ranking is produced the same way, and then books the time.